A backend developer has just joined a health startup and must build an interface through which other systems will exchange clinical data. He knows web APIs well but has never worked with the healthcare conventions.

For him, the relevant part of Anthropic's Claude for Healthcare plugin is the `fhir-developer` skill, listed for a general audience. It covers FHIR API development in three areas: R4 resources, SMART authorization and endpoint patterns. The README at the root of the anthropics/healthcare repository calls it a "FHIR API development guide for building healthcare endpoints." It is separate from the similarly named `fhir` skill, which is for providers and pulls a patient's chart and notes from an electronic health record's endpoint. The skill is at `skills/fhir-developer`, and like everything in the plugin it is experimental and under active development.